**A mock server that never sees the request**

Sam tests a Rust admin tool against a local mock server. His handlers for changing records listen for PUT and PATCH, and they never fire. The tool uses the Anthropic Rust SDK's beta organization resources, where the `update` methods for API keys, external keys, federation issuers and federation rules all send an HTTP `POST` to the resource's own path. Sam registers these four routes, each reached under `client.beta().organization()`:

- `api_keys().update(ApiKeyUpdateParams)` sends `POST /v1/organizations/api_keys/{api_key_id}`.
- `external_keys().update(ExternalKeyUpdateParams)` sends `POST /v1/organizations/external_keys/{external_key_id}`.
- `federation().issuers().update(IssuerUpdateParams)` sends `POST /v1/organizations/federation_issuers/{federation_issuer_id}`.
- `federation().rules().update(RuleUpdateParams)` sends `POST /v1/organizations/federation_rules/{federation_rule_id}`.

None of the four uses PUT or PATCH, and none adds a suffix after the identifier. Each path is the same one that the matching `retrieve` method reads with GET, so the mock has to tell the two calls apart by HTTP method.